An interview-practice tool reads `delta.text` from every streamed fragment, which stops fitting once a long session gets summarized mid-request.

With threshold compaction (beta `compact-2026-01-12`), the two delta types use different fields. A `text_delta` carries `delta.text`. A `compaction_delta` carries the summary in `delta.content`, guarded below with `or ''` to cover an empty value. When the stream ends, the Python SDK's `get_final_message()` returns the accumulated message, whose content becomes the assistant turn.

```python
with client.beta.messages.stream(
    betas=["compact-2026-01-12"],
    model="claude-opus-5-6",
    max_tokens=16000,
    messages=messages,
    context_management={"edits": [{"type": "compact_20260112"}]},
) as stream:
    for event in stream:
        if event.type == "content_block_delta":
            delta = event.delta
            if delta.type == "compaction_delta":
                print(f"Compaction complete: {len(delta.content or '')} chars")
            elif delta.type == "text_delta":
                print(delta.text, end="", flush=True)

    message = stream.get_final_message()
    messages.append({"role": "assistant", "content": message.content})
```

Appending `message.content` sends the `compaction` block back on later requests, which the shortened prompt depends on.